**The Environments page in the Claude Console**

The Environments page in the Claude Console is where a self-hosted sandbox for Claude Managed Agents is created. A self-hosted sandbox is one that the customer controls and in which the agent's tools run, instead of on Anthropic's infrastructure. Anthropic's May 19, 2026 announcement of the public beta pictured this page listing two environments, one cloud and one self-hosted.